`ProspectorCompany` and `Organization` are the two object types described in the Common Room Prospector usage guide. The guide belongs to the prospect skill of the Common Room plugin, a partner-built plugin in the GitHub repository anthropics/knowledge-work-plugins. `ProspectorCompany` stands for net-new companies, and `Organization` stands for accounts already in Common Room. The guide labels the distinction "Critical" and says never to conflate the two, since each type has its own fields and its own filter set.